"Who handles the move list we send, and who handles the invoice?" A new teammate on a chess-coaching app asks this after learning that the app's game commentary comes from Claude Platform on AWS. The senior developer had always answered "AWS" to both halves.

Only the second half points to AWS. Anthropic is the data processor for inference inputs and outputs, which here means the prompts containing each game and the commentary Claude writes back. Customers who use Claude through Claude Platform on AWS are subject to Anthropic's data use terms, published at `https://www.anthropic.com/legal`.

AWS processes billing and identity metadata under the marketplace model. So the teammate reads Anthropic's terms for questions about prompts and responses, and treats AWS as the party handling billing and identity information. On Amazon Bedrock, by contrast, AWS is the inference data processor.